**Worked example: reading a typical `srt-proxy` launch**

`srt-proxy` is the standalone HTTP proxy of Anthropic's Sandbox Runtime. It forwards a request only when a separate process, the decider, allows it. A typical embedding host, the program that runs the workload and the decider, launches it like this:

```sh
# fd 3: lifeline, fd 4: listening socket, fd 5: decider socket, fd 6: CA pipe
srt-proxy --lifeline-fd 3 --listen-fd 4 --decider-fd 5 --ca-fd 6 \
  --strip-response-header set-cookie set-cookie2
```

All four numbers are file descriptors that the host opened beforehand and the proxy inherits.

- **Descriptor 3** is the read end of a pipe held by the host. The proxy shuts down when that pipe ends.
- **Descriptor 4** is a socket the host has already bound and on which the proxy accepts: TCP, or a unix socket in a directory reachable only by the host.
- **Descriptor 5** is a two-way socket to the decider.
- **Descriptor 6** carries the certificate authority for TLS termination, a PEM private key and certificate, which the proxy reads to EOF. Dropping this flag would cause every CONNECT to be refused.

The last flag keeps `set-cookie` and `set-cookie2` response headers from ever reaching the client.

Suppose the host has two pipes to the decider rather than one socket. It would replace `--decider-fd 5` with `--decider-in <fd>` (decider-to-proxy) and `--decider-out <fd>` (proxy-to-decider). That variant works on Bun and with the compiled binary. Under Node it fails at start on either anonymous or named pipes, printing `decider unavailable: write error: read ENOTCONN` and exiting with code 2. A Node host should pass a socket pair instead, or keep `--decider-fd` as shown above.